The Anthropic webinar "Best Practices for Government: Cyber Defense and Incident Response with Claude," scheduled for January 27, 2027, listed human oversight of Claude among its announced topics. One item covered how analysts can check Claude's work before anyone acts. Another covered how to decide what Claude can see, what it can change, and what people review.